**Server-side fallback on a mid-stream block**

Server-side fallback retries on the same stream when Claude Fable 5's safety classifier blocks a response partway through. The partial output is kept, a content block marks the boundary, and the fallback model, Claude Opus 4.8, continues from the partial:

```json
{ "type": "fallback", "from": { "model": "claude-fable-5" }, "to": { "model": "claude-opus-4-8" } }
```

Nothing already streamed is ever discarded. The behavior requires the Messages API `fallbacks` parameter with the beta header `server-side-fallback-2026-06-01`, which the Claude API and Claude Platform on AWS currently support.